**Sending the key only in `X-Api-Key` from TypeScript**

Suppose a proxy in front of the Claude API reads `X-Api-Key`, and your code runs on the Anthropic TypeScript SDK v1, where the key normally leaves as a bearer token. Two entries solve it: one places the key in `X-Api-Key`, and the other sets `Authorization` to `null` so that the key isn't sent twice. Both belong in the client's `defaultHeaders` object.

```typescript
const client = new Anthropic({
  apiKey,
  defaultHeaders: {
    "X-Api-Key": apiKey,
    Authorization: null
  }
});
```